**Do account-level settings have any say in whether MCP tool images come back? I figured that was decided purely per request.**

They do have a say. With the Claude API's MCP connector (beta), images from MCP tools can be left out when your organization or workspace uses any of these:

- customer-managed encryption keys
- Access Transparency
- zero data retention

A request can therefore be correct, sending `mcp-client-2026-11-21` to a model such as `claude-opus-5-6`, and still lose the picture. These settings belong to the group of cases where images can be omitted, which differs from the cases where they always are. An omitted image is replaced by a `text` block for you and for Claude, and the response continues, so test each block's `type` before treating it as an image.